Permission screen protections in connector sign-up with Claude (beta) guard the page where a person allows an OAuth client to access their account. Build the allow button as a `POST` form under your cross-site request forgery (CSRF) protection, with a token tied to the session. Prevent other sites from showing the screen in a frame. After the form is submitted, redirect with status 302 or 303, never 307, which sends the form's contents to the client.